`computer_20251124` is the earlier form of the computer use tool on Claude Platform, and `computer_toolset_20260801` is the toolset form. Claude Fable 5.1 takes either one, with the `computer-use-2025-11-24` beta header needed for the earlier tool. Its successors are stricter. Claude Fable 5.2 and Claude Mythos 5.2 support computer use through the toolset, and declaring `computer_20251124` in a request to either model produces a 400 `invalid_request_error`. Amazon Bedrock is the one platform where that error doesn't occur.